**Questions and answers: the Anthropic Terraform provider's `examples` directory**

**What is in the directory?**
The `examples` directory of `anthropics/terraform-provider-anthropic` holds configurations for the Anthropic Terraform provider, sorted into Organization examples and Claude Managed Agents examples. The provider manages an Anthropic organization and Claude Managed Agents resources as code.

**Are the listed examples fragments that need assembling?**
No. Each listed example is a complete configuration, ready to copy and run once a credential and the input variables are in place.

**Which example shows an agent with MCP servers?**
That is `coding-agent`, in `examples/managed-agents/coding-agent/`. Besides MCP (Model Context Protocol) servers, its agent comes with a vault, a skill, a memory store, and a custom tool.

**Is there an example in which one agent coordinates others?**
Yes. `multi-agent-team`, in `examples/managed-agents/multi-agent-team/`, creates a coordinator agent and two specialists.

**How do those two examples differ?**
`coding-agent` equips a single agent with five kinds of addition, while `multi-agent-team` is described by its lineup of agents, with one coordinator and a pair of specialists.

**What are the `resources/` and `provider/` folders for?**
Their files are the snippets displayed on the reference pages in `docs`. They are separate from the examples grouped under `organization/` and `managed-agents/`.

**Will a copied example keep working unchanged?**
The provider is in public beta, and Anthropic says there may be breaking changes that require updates to a configuration.